Lawyers in private practice, from solo practitioners to small and large firms, work across many clients and matters, and context from one engagement must not leak into another. Anthropic's Product Counsel plugin, `product-legal` in the `anthropics/claude-for-legal` GitHub repository, addresses this with matter workspaces: separate contexts, one for each client or engagement. The piece that manages them is a thin file-management layer, the skill named `matter-workspace`.